**`$.ui.place` and the `Placed` render site**

`$.ui.place` and the `Placed` render site are the two halves of a transcript row in a Claude Code mod. A render site is a place in the interface where a mod can draw, and Claude Code fires the `ui.render` event before drawing one. First, the mod calls `$.ui.place` with an `id`. Second, its `ui.render` hook for `Placed` returns what the row displays. `$.ui.place` needs Claude Code v2.1.314 or later, and rows appear in the terminal.

```javascript
await $.ui.place({ id: 'build-status' })
```